**Which Helm versions are OK for the self-hosted Claude Managed Agents sandbox chart on GKE? I figured any Helm 4 beats Helm 3.**

Not every Helm 4 release is safe to use. On Google Kubernetes Engine (GKE) 1.36.3-gke.1767000 or later, the sandbox chart can refuse Helm 4.0.0 through 4.1.0.

For the upgrade to 0.20.0 on those GKE versions, use either Helm 3 or Helm 4.1.1 or later. If you're on Helm 3 today, you can stay there. If you want Helm 4, go straight to 4.1.1 or a later version, and confirm which one is installed on the machine that runs the upgrade.